**The thin C++ adapter guardrail**

The Unreal Join/Start Pattern of the partner-built Zoom plugin, in the Meeting SDK skill in anthropics/knowledge-work-plugins, closes its Blueprint/C++ Guardrails with this recommendation: "Keep a thin C++ adapter for shared validation logic when Blueprint nodes diverge." The adapter is a small layer of C++ code that holds validation logic used in common. The recommendation is conditional, applying to the case where Blueprint nodes diverge.